**Q: Beginner question: how does the agent even know it has memory, or whether it's allowed to write to it?**

The platform tells it. For each memory store attached to a Claude Managed Agents (beta) session, a short description of the mount, meaning the sandbox directory holding the store, is added to the system prompt automatically. That description has five parts: the display name, the mount path, the access mode (`read_write` or `read_only`), the store's `description`, and any `instructions` you supplied when attaching it.

Because the agent reads your `description` and `instructions` there, write them to say what the store holds and how to use it. Amazon Bedrock is an exception to the mount model, since stores there are reached through service-run memory tools.